**Single containers (pattern 4) for a Claude Agent SDK agent**

The single-container pattern, number 4 in the Claude Agent SDK hosting guide, multiplexes many sessions (individual conversations) into one container. In the Claude Cookbook notebook "Hosting your agent", which deploys a Python research agent, tier 1b on Docker and tier 2 on Modal do exactly this. One container is one blast radius, meaning the scope that a problem can affect. Tier 3 on Kubernetes exists for the point where sharing is no longer acceptable and each session needs a blast radius of its own.